Idle status on a Claude Managed Agents session (beta) is not a signal that all output files are listed. Files that the agent wrote to `/mnt/session/outputs/` reach the session's Files API list shortly after writing finishes, and that can be a few seconds after the session has gone idle. A missing file calls for a short pause and a second list request. Presence in the list is the reliable sign, since a listed file has completed its upload.